Up to one hour is how long a session that has never been sent a message can keep a worker busy in self-hosted Claude Managed Agents running under Docker Compose (a development setup). Such silent sessions cost capacity because the stack has only 10 workers, each serving one session's sandbox container, and a few forgotten test sessions leave fewer workers for the session you actually use. The step that assigns the worker is session creation, for example through the `ant` CLI's `beta:sessions create` command, and it happens before anyone has typed anything to the agent.